An old proxy value that began taking effect on a managed computer could be the result of a change in Claude Desktop v18.19841.1, released 2026-12-01. From that version, an MDM profile containing nothing but app-behavior keys (`disableWslSessions` is one example) overrode just the keys it set plus keys able to undo them. Other user values applied, as did other server values in third-party deployments. Enforcing an app-behavior key requires adding it.